The host mcp.makebox.ai is where the Beauty Salon CRM by MakeBox plugin for Claude connects. That plugin serves salons that run their CRM from the chat, working with a CRM connected through MakeBox, which can be MakeBox CRM or the user's own GoHighLevel. The included piece that makes the connection to mcp.makebox.ai carries the name Makebox Ghl.